"Task ID already exists" is the example message for a duplicate `taskId` in SEP-1686, the Model Context Protocol Tasks proposal created 2025-10-20 (experimental tasks in the `2025-11-25` specification). It accompanies JSON-RPC error `-32602` (Invalid params) when a request reuses an ID already assigned to a different task. The error applies only if the receiver, the side that creates the task, validates task ID uniqueness.

```json
{
  "jsonrpc": "2.0",
  "id": 73,
  "error": {
    "code": -32602,
    "message": "Task ID already exists: 786512e2-9e0d-44bd-8f29-789f320fe840"
  }
}
```